Priya has just moved from customer support into her first product role at a language-learning app. She has written a dozen short statements of what learners want, and she needs a way to judge whether they are any good.

These statements are user stories, written as "As a [user type], I want [capability] so that [benefit]". The write-spec skill in Anthropic's product-management plugin names six qualities of good ones. They are Independent, meaning they can be developed and delivered on their own. They are Negotiable, because details can be discussed and the story is not a contract. They are Valuable to the user, not just the team. They are Estimable, so the team can roughly estimate the effort. They are Small enough to complete in one sprint or iteration. They are Testable, with a clear way to verify that they work.

Priya can check each story against all six.